The `jq` command below decodes the Idira Secure Workload Access JWT-SVID (identity token) that spiffe-helper stores in the file named by `ANTHROPIC_IDENTITY_TOKEN_FILE`. It outputs `iss`, `sub`, `aud` and a `lifetime` computed as `exp` minus `iat`, which are the values to check when Workload Identity Federation to the Claude API fails. Run it in the environment where the workload itself runs.

```bash
jq -rR 'split(".")[1] | gsub("-";"+") | gsub("_";"/") | @base64d | fromjson
 | {iss, sub, aud, lifetime: (.exp - .iat)}' "$ANTHROPIC_IDENTITY_TOKEN_FILE"
```